The workspace list of an `include` or `exclude` telemetry destination, in the Claude API's beta Telemetry Destinations endpoints for OpenTelemetry destinations, holds at most 1,000 workspaces. It can be changed in two ways. A caller can add or remove one workspace at a time, or can replace the whole list with an update to the destination.

```
POST   /v1/organizations/telemetry_destinations/{destination_id}/workspaces/{workspace_id}
DELETE /v1/organizations/telemetry_destinations/{destination_id}/workspaces/{workspace_id}
POST   /v1/organizations/telemetry_destinations/{destination_id}
```

These lines show the add, remove and update requests in that order.